**Does one wrongly marked request spoil the whole job?**

Minutes after submitting 2,000 alt-text requests as a message batch, an engineer at a museum catalog service spots a bug. One request was copied from the live code path and still says that a member museum should pay. The engineer considers rebuilding the entire job.

That isn't needed. The marking comes from Linked billing, a beta feature of Claude Platform OAuth that bills Claude API requests to a customer's own Claude organization. Message Batches can't bill a customer, so the marked request is refused, but the refusal affects only that request. The batch's other requests run as usual.

The refused request's result is `errored` with an `invalid_request_error`, and nobody is billed for it. The engineer resends only that one as a request the catalog service pays for, with `bill_to` set to `self` or with no `billing_policy` field.